Three hundred requests per minute is the shared ceiling for every `GET` and validation request in the Claude Enterprise Plugins API, so a bulk download of archives competes with other reads for the same budget. The count belongs to the organization where the key was created, or to the parent organization when the key has none of its own. Calls to `GET /v1/organizations/plugins/{plugin_id}/versions/{version}/content`, the Download Plugin Version Archive endpoint, fall under this rate limit.